**Does `expires_at` belong inside `refresh` for an `mcp_oauth` credential? And is `scope` an array?**

No on both counts. A Claude Managed Agents vault stores credentials for MCP servers, and in an `mcp_oauth` credential, `expires_at` sits at the top level of `auth`, next to `access_token`. The nested `refresh` block holds `refresh_token`, `token_endpoint`, `client_id` and `scope`. The scope is a single space-separated string such as `'channels:read chat:write'`. Here is the `auth` array for `$client->beta->vaults->credentials->create`, a beta call in the Anthropic PHP SDK:

```php
$auth = [
    'type' => 'mcp_oauth',
    'mcp_server_url' => 'https://mcp.slack.com/mcp',
    'access_token' => 'xoxp-...',
    'expires_at' => '2026-04-15T00:00:00Z',
    'refresh' => [
        'token_endpoint' => 'https://slack.com/api/oauth.v2.access',
        'client_id' => '1234567890.0987654321',
        'scope' => 'channels:read chat:write',
        'refresh_token' => 'xoxe-1-...',
        'token_endpoint_auth' => [
            'type' => 'client_secret_post',
            'client_secret' => 'abc123...',
        ],
    ],
];
```